"Port already in use" and "Cannot read property of undefined" are two errors listed under Step 5, Common Issues and Solutions, in the Debugging Guide of the archived repository anthropics/riv2025-long-horizon-coding-agent-demo. For the port error, the coding agent checks the port, kills the process, and then restarts the server:

```bash
lsof -i :<backend_port>
pkill -f "node server"
```

For the undefined-property error, the agent adds existence checks, logs the object before accessing it, and checks async timing.